Curriculum plans, quizzes, behavior support plans and report card comments are among the materials that teachers prepare, and a K-12 teacher can have all four generated by giving simple prompts to one AI platform. They are examples from a set of over a dozen artifacts that the platform can produce. According to Anthropic's customer case study, the platform is MagicSchool, a Claude-powered copilot for educators and students.